The OpenText SDP plugin on the Claude marketplace, which connects AI assistants to OpenText delivery products through the Model Context Protocol (MCP), provides nine tools. Its listing names them in this order:

- `add_comment`
- `create_entity`
- `get_entities`
- `get_entity`
- `get_entity_field_metadata`
- `get_entity_labels`
- `get_entity_type_metadata`
- `get_entity_types`
- `update_entity`

Six of the nine names begin with `get_`, and the other three begin with `add_`, `create_`, and `update_`.